**Q: When Claude Desktop deletes an old Cowork task, do the files Claude made in my connected folder get deleted too? What about my artifacts?**

No, both stay. With the HIPAA configuration applied, Claude Desktop's automatic deletion covers inactive Cowork (local mode) task folders in `local-agent-mode-sessions`. It doesn't cover these two locations:

- **Folders you connect to a task**: your own files, including any that Claude created or changed there
- **The Cowork files folder** (`~/Claude` by default): artifacts, scheduled tasks, and project files

A task's transcript, uploaded files, and outputs are stored in its task folder, so those are deleted along with the task. Administrators should note that securing and deleting the data in the two locations above is the organization's responsibility.